**Decision guide: prompt caching or programmatic tool calling?**

These questions help pick a cost reduction for a tool-heavy agent on Claude's Messages API.

**Have you tried caching yet?** Begin there, since it takes one line. Prompt caching stores the opening part of a request so that reading it again is much cheaper. You can mark the cache point yourself with `cache_control` on the last tool, or use automatic caching, where a single top-level `cache_control` field lets the API place the point. In a Claude Academy demo from September 2026 on `claude-sonnet-5`, caching 14 tool definitions (3,305 tokens) lowered the input cost of eight questions from $0.0554 to $0.0154. Results may differ on newer models.

**Are your tool calls independent?** With programmatic tool calling, Claude writes a script that calls the tools and reads only its printout. That suits lookups that don't depend on each other. When Claude must reason over each result before making the next call, it helps little.

**Does your model and platform support it?** Programmatic tool calling runs on the Claude API, Claude Platform on AWS, and Microsoft Foundry deployments hosted on Anthropic. It isn't supported on Claude Haiku 4.5.

**Do your tool settings conflict with it?** As of October 2026 there are three limits:

- Tools marked `strict: true` aren't supported.
- `disable_parallel_tool_use`, the `tool_choice` setting that holds Claude to one tool call per response, isn't supported.
- `tool_choice` can't force Claude to call a tool from the script.

**Does it pay off on your traffic?** Test it after caching is in place. Run some of your usual traffic with and without `allowed_callers`, the field that marks the tools the script may call, and compare each run's billed input tokens.